**Reference: anatomy of the estate and tax brief**

The estate-and-tax-brief skill in Anthropic's Claude for Financial Advisors plugin prescribes six sections for its meeting-ready brief on a household, always in the order below.

1. **Executive Summary.** A short plain-English view of overall estate funding.
2. **Since We Last Met.** A recap of what was discussed and what has been actioned.
3. **Document status.** The key estate documents, whether each is signed/executed, and any observations internal to a single document.
4. **Prior-year tax look-back.** Figures attributed to the return or report that supplied them, with every rate shown alongside its tax dollars and income basis.
5. **Comparison table.** What the plan intends set against what the accounts show.
6. **Flags.** Mismatches sorted by priority.

The fifth section has the strictest format. Each account or position gets one row, and the headings appear exactly as follows, with nothing between them:

**Account / Position** | **Intended per plan** | **Actual titling / beneficiary** | **Match?**

Additional values or notes belong to the right of Match?. The skill's rationale is that an advisor reads this table across many households, and an unchanging set of four columns is what makes it quick to scan.

Unknown values have set wording, since Claude is told never to leave such a cell empty or to guess at it.

| Situation | Cell text |
|---|---|
| The plan did not supply an intended owner or beneficiary | "— pending estate documents" |
| No system returned the actual titling or beneficiary | "— pending [system]" |
| Either side of the row is pending (Match? column) | "can't compare — [the side that's missing]" |

A row with a pending side is never marked "Yes" or "No".